Cache read pricing in Claude's prompt caching falls into three tiers, each a percentage of the model's own base input price:

- 10%: Claude Sonnet 4.6
- 5%: Claude Opus 5.6, Claude Opus 5.5, Claude Sonnet 5.6 and Claude Sonnet 5.5
- 2.5%: Claude Fable 5.2, Claude Fable 5.1, Claude Mythos 5.2 and Claude Mythos 5.1

Because the tier changes with the model, a rate quoted for one model should not be carried over to another.